Does hosting the sandbox yourself make agent sessions eligible for zero data retention (ZDR)? For Claude Managed Agents (beta, on the Claude API and Claude Platform on AWS), self-hosting alone is not the stated condition. The general status is not eligible for ZDR, and the only exception combines two things: the Managed Agents deployment is self-hosted, and it falls under Legacy ZDR. That exception is named self-hosted Managed Agents under Legacy ZDR.